**I opened STATES.md in the fraud-detection skill of anthropics/healthcare and it's a big table. What am I looking at in each row?**

Each row of that state Medicaid policy checklist covers one state and has five columns. The first is a completion checkbox, `[ ]` or `[x]`. Next come the state's abbreviation and the index URL that was discovered for its policy documents. The "PDFs" column holds a count: about 60 for NY, 1 for MI, and between 13 and 18 for the other states in the rows from TX through MN. The last column, "Notes", describes how the state publishes its policy, including whether the command-line download tool curl works or a browser is needed. Colorado's note, for instance, ends with "browser-only".